A consultant has built chat handling for a client's meeting app and is now asked for polls, then breakout rooms. She worries that each request means learning a new design from scratch.

The Zoom plugin's Windows Meeting SDK guide, partner-built and found in Anthropic's knowledge-work-plugins repository, gives a five-step "Universal Formula", where `[Feature]` stands for the feature's name:

1. Read the header file to find `I[Feature]Controller` and `I[Feature]Event`.
2. Implement an event listener that inherits `I[Feature]Event`, with all its methods.
3. Get the controller with `meetingService->Get[Feature]Controller()`.
4. Register the listener with `controller->SetEvent(new YourListener())`.
5. Use the feature by calling controller methods.

The controller carries actions and queries, and the event interface carries callbacks. The guide says this pattern works for all 35+ controllers, so by its account the steps she followed for chat are the same ones she repeats for polling and breakout rooms.